A comic shop's website should show a spoiler-free teaser under each back issue. Claude wrote the teasers in bulk, but the Java developer, who expected each result to be a plain string, finds nested objects instead.

In the Message Batches API, a successful result wraps a whole message, and a message's content is a list of blocks. The Java SDK path has three steps. `response.result().succeeded()` is present when the request worked. `ok.message().content()` lists the content blocks. `block.text()` is present for a text block, and `text.text()` holds the words.

```java
String id = response.customId();
response.result().succeeded().ifPresent(ok ->
    ok.message().content().forEach(block ->
        block.text().ifPresent(text ->
            System.out.println(id + ": " + text.text()))));
```

Here `response` is one `MessageBatchIndividualResponse` from `resultsStreaming(batch.id())`. The `ifPresent` calls skip requests that did not succeed and blocks that are not text.